**The notes between tool calls come back in thinking blocks, so they're Claude talking to itself, right?**

No. On supported models such as Claude Opus 5.6, a progress update travels in a thinking block, but it is not reasoning. Its audience is the human who is watching the agent work. The note is brief and covers two things: what Claude found, and what it does next. It is placed directly ahead of the tool call that it introduces.

Picture an agent investigating logins that fail after an hour. After reading `auth.py`, Claude notes that tokens last an hour and that it is checking whether `session.py` refreshes them, and then it calls the file-reading tool. To see such text on the Messages API, set `thinking.display` to `"updates"` and send the `thinking-display-updates-2026-08-18` beta.